Keeping running tools alive, rather than cancelling the turn, is the outcome of a change in Claude Code 2.1.281. A person who presses ctrl+enter, or ctrl+x followed by ctrl+s, while tools are still running has those tools moved to the background. Both shortcuts belong to the Claude Code command called send now, which cancelled the turn before this version.